A cluster change window at an electric-scooter repair chain opens in four days. The Owner would like to prepare every credential today, so that the engineer can connect a parts-inventory MCP server to claude.ai and have the deployment create its own certificates.

The credential for that job is the setup token of an MCP tunnel in Claude Enterprise. It expires after 1 day unless the Owner selects 7 days under **Expires in**, so a token made today needs the 7-day choice to last until the window. The Owner clicks **Create setup token** under **Setup tokens**, enters a name, and copies the token, which is shown once.

Whoever holds a setup token can add or revoke a certificate authority (CA) on the tunnel. If the engineer used their own certificates, meaning their own server certificate or their own CA, the Owner would skip this token.